Fingerprints are the mechanism behind cache diagnostics, the Claude API feature that explains prompt cache misses. For every request containing the `diagnostics` object, the API stores a lightweight fingerprint, made of hashes and token-count estimates, keyed by the response `id`. When the following request sends that `id` as `diagnostics.previous_message_id`, the API rebuilds the fingerprint for the new request and compares it with the stored one. The response then carries its own `diagnostics` object, which describes the first point of divergence.